**Status 200 on an `APIError`: in-stream errors in Managed Agents (Python)**

Status 200 is what an error event inside a Claude Managed Agents event stream carries. The reference tool loop (beta `sessions.events.stream`; Python 3.11+, `anthropic` 2.19.0+) raises only for 4xx statuses apart from 408, 409 and 429, so this case falls through to a reconnect. Every other non-fatal `APIError` follows the same path: print it, sleep 1 second, open the stream again.

```python
except APIError as error:
    status = getattr(error, "status_code", None) or 500
    if 400 <= status < 500 and status not in (408, 409, 429):
        raise
    print(f"Stream failed, reconnecting: {error}")
await asyncio.sleep(1)
```